An agent that should spend about 64,000 tokens across its whole loop needs that figure written into the request. On the Claude API, the number goes in a field named `total`, beside a `type` field whose only value is `"tokens"`:

```json
{"type": "tokens", "total": 64000}
```

This object is the `task_budget`, and it is nested inside `output_config`. The object alone is not enough: task budgets are a beta feature, so the header `task-budgets-2026-03-13` must accompany the request. The allowance is advisory.